**Decision guide: instruct Claude or restrict the app in a 3P deployment**

Administrators of third-party (3P) deployments of Claude Desktop received both kinds of lever in v1.37937.0 (2026-08-25). The choice depends on whether a rule is advice or must hold.

**You want Claude to follow a house convention.** Use `organizationInstructions`. The key, added in that release, appends up to 3,000 characters to Claude's system prompt in Chat, Cowork and Code sessions. It can be set through device management, a local configuration file or the bootstrap response. The text is guidance that the model follows and is not an enforced control, so it suits preferences such as a writing style.

**You want a policy on particular commands.** Use `builtinToolPolicy`. The release extended it from bare tool names to argument-scoped Claude Code permission rules, for example `Bash(curl *)`. Two exceptions apply: entries for `WebSearch` and `WebFetch` stay bare tool names, and an entry that is not a usable rule is rejected with a configuration error.

**You want to stop members from bringing their own plugins.** Turn off `userPluginMarketplacesEnabled` to block member-added marketplaces and `userPluginUploadsEnabled` to block uploads. The add options are then hidden and adds are refused. Keys that are left unset change nothing.

**You want the Code tab to respect folder limits.** Set `allowedWorkspaceFolders`. From v1.37937.0, the Code tab's file pane and git panel followed that setting.